Daniel is the only administrator at a design agency. He is tired of writing app settings by hand in the company's device-management (MDM) tool, and he doesn't want to run a server just to hand out configuration to staff laptops.

For Claude Desktop on third-party (3P) mode, where the app routes model inference through a provider that the organization configures, there is a third route. The Enterprise Admin Console for Desktop 3P, found under **Organization settings** on claude.ai, lets an organization manage its deployment rather than authoring the configuration in MDM or hosting its own bootstrap server. Anthropic hosts the console, so Daniel has no bootstrap server of his own to operate. Before switching, he should tell the agency's owner that use of the console is subject to Anthropic's Commercial Terms of Service at https://www.anthropic.com/legal/commercial-terms.